Why do many retail leaders still lack a clear path to AI transformation? People who grasp both AI capabilities and retail operations are hard to find. Customer service involves a tension between automation and the "human touch." Return on investment (ROI) is hard to forecast because seasonal demand is volatile. Retailers' technology is also split among e-commerce platforms, point-of-sale systems, inventory management, customer relationship management (CRM), and marketing automation. These four obstacles are the ones Anthropic names in the foreword of "The enterprise AI transformation guide for retail."